**Trading a few points of score for faster agent runs**

A time reduction of 7% to 47% appeared in Anthropic's internal, directional tests of Claude agents, paired with a score that dropped by a few points. A developer who values a quicker finish enough to accept that loss can apply the same approach: state to the model that time is important and display the time used so far. Claude Platform lists this elapsed-time clock among the tradeoff levers.